A podcast platform generates show notes from episode transcripts. Its usage chart jumps by nearly a third on the day the team moves from Claude Haiku 4.5 to Claude Haiku 5.5, though the episodes are no longer than before and the prompt is unchanged.

The tokenizer explains it. A tokenizer splits text into the tokens that a model counts, and Claude Haiku 5.5 uses a newer one that counts the same text as about 30% more tokens than Claude Haiku 4.5 does. A transcript measured at 80K tokens on Claude Haiku 4.5 comes to roughly 104K on Claude Haiku 5.5.

Token estimates carried over from Claude Haiku 4.5 need redoing. The shift matters for cost too: Claude Haiku 5.5 charges $0.10 / $0.50 per million tokens for prompts of 100K tokens or fewer and $0.50 / $2.50 above that, so that example transcript crosses the line.